An agent that compacts its context, injects system reminders, or swaps tools partway through a session may be rewriting earlier turns of a Messages API conversation. Such an integration may need adjustment on Claude Mythos 5.2 and Claude Fable 5.2 from any account, and on Claude Haiku 5.5, Claude Sonnet 5.5, Claude Opus 5.5, and Claude Fable 5.1 from accounts opened August 31, 2026 (00:00 UTC) or later. The reason is preserved thinking, which requires encrypted thinking blocks to be resent with the system prompt, tools, and messages that produced them.